**Separate settings for tool output and for thinking**

An agent might want one policy for old tool output and another for earlier reasoning. The Claude API allows this because each kind of content has its own strategy with independent configuration. Tool results are handled by `clear_tool_uses_20250919`, and thinking blocks by `clear_thinking_20251015`. Both are applied by the API, not the SDK, at a point before Claude sees the prompt. Together they make up server-side context editing, a beta feature enabled with the `context-management-2025-06-27` header.